Priya is starting a tool that summarizes customer interviews for a small design agency. Her prototype runs on her laptop today, a nightly job is planned for a server, and an iPhone companion app may follow. She wonders whether one way of identifying herself to Claude covers all three.

Every request to the Claude API carries a credential, which tells the API who is calling. The caller can be a person like Priya, or a service account in her organization. For accounts and organizations in the Claude Console (`platform.claude.com`), code that calls Claude has four ways to authenticate: CLI sign-in, Workload Identity Federation, App Attest and a Developer API key.

The choice depends on where the code runs. Her laptop suits CLI sign-in, and the iOS app suits App Attest. The server uses Workload Identity Federation if it has an identity provider, and a Developer API key otherwise.